Crunchbase MCP, which brings Crunchbase's private market data into AI tools and agents through the Claude marketplace, includes forecasts of what a company is likely to do next. Examples that Crunchbase gives are funding, acquisition, IPO (initial public offering), growth, shutdown and headcount cuts. Alongside these forward-looking predictions, it also provides an estimated current valuation for the company.